**If I wasn't paying for Perplexity, which Claude model was in that tier, and why did they go with that one?**

Perplexity used Claude 3 Haiku in its free tier. Anthropic's customer story described Claude 3 Haiku as the fastest and most cost-effective model for its intelligence category, and it tied those qualities to Perplexity's economics: the model let the answer engine offer free users a high-quality experience without affecting financial sustainability. As an illustration of speed, the story said Claude 3 Haiku can read a data-dense research paper with charts and graphs in less than 3 seconds. Paid users got different options, Claude 3 Opus and Claude 3.5 Sonnet.